**Contact groups in Zoom are managed through the same `/groups` endpoints as regular groups, right? I was about to POST there.**

They aren't. In the Zoom Users API, as inventoried by the Zoom plugin in Anthropic's knowledge-work-plugins repository, contact groups live under `/contacts/groups`, separate from the `/groups` endpoints. A POST to `/groups` creates a group, while a contact group is created with POST `/contacts/groups`. The eight contact group operations are:

```
GET, POST            /contacts/groups
GET, PATCH, DELETE   /contacts/groups/{groupId}
GET, POST, DELETE    /contacts/groups/{groupId}/members
```

GET on the first path lists contact groups. The second path gets, updates or deletes one contact group. The third lists, adds or removes members.